After years as a company's staff lawyer, Tomás has opened his own office and taken on two clients. A colleague told him the legal plugin he uses can keep separate files per client, yet he has never seen that feature.

He never saw it because matter workspaces in the privacy-legal plugin, part of Anthropic's claude-for-legal repository, are off by default. A matter workspace separates one client or engagement's context from every other. In-house users have one client and work from practice-level context only, so they do not need it.

There are two ways the feature turns on. Private-practice users get it at the cold-start interview, the plugin's first-run setup conversation. It can also be enabled by editing the `## Matter workspaces` section in the practice-level CLAUDE.md, found at `~/.claude/plugins/config/claude-for-legal/privacy-legal/CLAUDE.md`.